The Claude API and Claude Platform on AWS are the two platforms listed as supporting webhooks in Claude Managed Agents. On both, Managed Agents is the only API listed for the feature, and its status is beta. A webhook here is a notification sent to a registered HTTPS endpoint when a major event occurs, for instance when a new multiagent thread opens (`session.thread_created`).